The oncall memory in the claude-tag-oncall plugin is the shared set of notes that every Slack channel in a workspace reuses, and it includes a tools list. The plugin has Claude record there which connectors exist in the workspace. Claude is directed to treat that list as a record of what exists, not as access it has. An entry in the tools list therefore does not by itself mean Claude can reach that tool.